**Starting a writing, learning or coding task with one button**

A person who wants to begin a common task in Claude's interface, such as writing, learning or coding, can get going quickly by using a control placed under the chat input. The person chooses when to press it, so the workflow starts on the user's decision. These controls are Claude's workflow buttons, and they show how prompts, the user-controlled primitive of a Model Context Protocol (MCP) server, are meant to work.